**Allowed domains still unreachable from Claude Code under the unified HIPAA configuration**

An Owner may turn on **Allow network egress**, add hosts, and find that Claude Code cloud sessions in personal environments reach none of them. In an organization with the unified HIPAA configuration applied, cloud sessions get those domains only when **Domain allowlist** is **Package managers only** or **None**. The value that blocks every domain allowed under the toggle is **All domains**, so the fix is to switch away from it.